Common Room's `Me` object, which represents the currently authenticated user, returns a user profile. The partner-built Common Room plugin's context guide lists five items in it: the login identifier (email or username), the full name and display name, the job title and role, the user's Persona in Common Room (for example AE, SDR, CSM or Manager), and all linked profiles (for example a Salesforce user ID or a LinkedIn handle).